**The organization's name in Claude Desktop on 3P configuration**

Some configuration values for Claude Desktop on third-party (3P), such as the name of the organization, are supplied by Anthropic, which takes them from the organization's settings. An administrator working in the **Desktop 3P** section of **Organization settings** on claude.ai has no way to assign these keys there. Keys of this kind are excluded from what the Enterprise Admin Console can set.